Claude for Sheets offered a quick start through a provided template workbook: a user made a copy of that workbook and worked from it. A reference answer in the Claude Cookbook's retrieval augmented generation (RAG) guide, published July 2, 2024, gave this as the way to get going fast. The Claude 3.5 Sonnet judge accepted a generated answer that described the same route in more detailed steps.